`k12-lesson-plan-creation`, Anthropic's skill for building new K-12 lessons, has a description that states when to load it: "Load this skill BEFORE asking the teacher any clarifying question about grade, subject, topic, standard, or timing." The instruction holds even if the teacher has not yet stated the grade, subject or topic. Loading comes first, and any clarifying questions follow.